A property-management bot written in Ruby can cancel tenants' maintenance visits. The developer wants to veto such calls from the loop, leaving the tool code untouched.

Approval is best done in the manual loop, but some SDKs' tool runner (beta) allows a take-over: inspect the tool call in the yielded message, then send the assistant message and a `tool_result` for every call yourself. In Ruby, inside `each_message`:

```ruby
runner.feed_messages({ role: "assistant", content: message.content }, { role: "user", content: tool_results })
```

This stops the function in Ruby. The number of turns must be limited, and `max_iterations` doesn't count these turns, so she counts them herself.

The technique doesn't port everywhere. In Python and C# the function still runs after a take-over, and Go has none. In those three SDKs the gate belongs inside the tool function, returning a "user declined" result.